**Q: Acquisition and activation both concern new users, so the metrics-review skill treats them as one category, right?**

No, they are separate stages. In the metrics-review skill from Anthropic's product-management plugin, each is its own group of L1 metrics, the skill's health indicators. Acquisition asks whether new users are finding the product. It covers new signups or trial starts (volume and trend), signup conversion rate from visitors to signups, channel mix, and cost per acquisition for paid channels. Activation asks whether those new users reach the value moment. It covers activation rate (the percentage of new users who complete the key action that predicts retention), time from signup to activation, setup completion rate for onboarding steps, and the first value moment, when users first experience the core product value.